**`DELETE /v1/code/runners/self-hosted/pools/$ENVIRONMENT_ID`**

This call removes a Claude Code self-hosted environment (public beta on Team and Enterprise plans). Send it when a CI run finishes so each run starts clean. `$ENVIRONMENT_ID` is the environment's ID, and `$ADMIN_TOKEN` is the claude.ai OAuth access token of an account with an Owner role, passed via stdin with `-H @-`, which requires curl 7.55 or later.

```bash
curl -fsS -X DELETE -H @- \
  -H "anthropic-beta: ccr-byoc-2025-07-29" -H "anthropic-version: 2023-06-01" \
  "https://api.anthropic.com/v1/code/runners/self-hosted/pools/$ENVIRONMENT_ID" \
  <<<"Authorization: Bearer $ADMIN_TOKEN"
```